**Which field confirms that a compaction finished?**

*I expected some special response type for summaries, but `type` still says `"message"`. What should my code check?*

Check `stop_reason`. With on-demand compaction, the beta Claude API feature (header `compact-2026-09-04`) that returns a conversation summary on request, a completed call has the stop reason `"compaction"`. The rest of the envelope is familiar: `"type": "message"` and `"role": "assistant"`, so those two fields won't identify it.

In the Anthropic Python SDK, with `response` being the result of the compaction request:

```python
if response.stop_reason == "compaction":
    print("Summary received")
```

The check is worth making before you remove any history. A call that reaches its `max_tokens` limit returns no summary, and in that case you have no `compaction` block to put in place of the old messages.